Lena has several MCP servers connected to Claude Code and publishes one of them as a chat bot that other people install for remote approvals. She asks who sees the command text, and whether she can trust it when rendering messages.

Her bot is a Claude Code channel with permission relay (research preview; Team and Enterprise organizations must enable channels). Claude Code v2.1.234 or later masks recognizable credentials in a request's `description` and `input_preview`, and that masking doesn't change who receives the fields. Whatever stays unmasked goes only to servers opted in with `--channels` or the development flag. Since Lena doesn't control the client fleet, her server should treat both fields as untrusted. Her users may run clients before v2.1.211, which relay `description` raw.